Suppose you fixed a mistyped domain on a Claude Enterprise MCP tunnel install and no other tunnel played any part. Nothing needs comparing or revoking elsewhere, so you leave out the certificate authority (CA) fingerprint comparison and the revocations on a wrong tunnel, which are steps 2 and 3 of the cleanup. One revocation task applies in every domain or ID correction, this one included: an Owner revokes any setup token obtained for the correct tunnel that isn't revoked yet. That task is step 1.